Priya maintains a small internal HTTP wrapper that her logistics company uses for Claude API calls. She is adding a function that looks up a stored file's details, and she must decide which request headers the function should let callers set.

The call she is wrapping is Get File Metadata, `GET /v1/files/{file_id}`, from the beta files endpoints of the Claude API. It accepts three headers, and each is optional:

- `anthropic-version`, a string, for example `2026-10-21`
- `anthropic-beta`, an array of `AnthropicBeta` values
- `anthropic-workspace-id`, a string

Priya therefore gives her function three optional arguments, two typed as strings and one as a list. The credentials travel separately: a request to `api.anthropic.com` carries `Authorization: Bearer $ANTHROPIC_API_KEY`. The Claude Platform on AWS form of the same request shows `anthropic-workspace-id` in use, set to `$ANTHROPIC_AWS_WORKSPACE_ID`.